The `SKILL.md` file of Anthropic's `pdf` skill, in the anthropics/skills repository, is titled "PDF Processing Guide". It covers essential PDF processing operations using Python libraries and command-line tools. Two other files extend it. REFERENCE.md is where it sends Claude for advanced features, JavaScript libraries and detailed examples. FORMS.md applies to form filling: when a PDF form needs to be filled out, the guide tells Claude to read that file and follow its instructions.